**Q: We run everything on Google Cloud. Does Anthropic have any training on using Claude there?**

Yes. Claude Academy offers a course called "Claude with Google Cloud's Vertex AI". It is organized into these modules, in order:

1. Accessing Claude with the API
2. Prompt evaluation
3. Prompt engineering techniques
4. Tool use with Claude
5. Retrieval Augmented Generation
6. Features of Claude
7. Model Context Protocol
8. Agents and workflows
9. Final assessment

The first module includes a lesson titled "Vertex AI Setup", followed by "Making a request". The first eight modules each teach a topic and close with a quiz, while the ninth holds the final assessment quiz.